`Variant` objects fill the required `variants` array of a hillclimb/v2 `state.json`, one for each version that the hillclimb eval report compares. Only `id` is required, with values like `"baseline"` or `"v1"`. Optional fields include `label`, `description`, `target` and `change_rationale`. The `target` is one of `"system_prompt"`, `"skill"`, `"tools"` or `"code"`, and `change_rationale` is markdown that the report renders above the diffs.

```json
{ "id": "v1", "label": "Shorter prompt", "target": "system_prompt" }
```